**Q: Say I get my four documents back and want to swap the context that all the tiers use. Where does Claude start with an edit like that?**

It starts in the baseline file rather than in the finished documents. Anthropic's k12-lesson-differentiation skill has Claude re-read `references/output.md`, the hard requirements for every document's content, before any revision turn. Claude then makes targeted edits to `differentiation.json` first, the single file from which the teacher plan and three tier documents are built. Content that several documents have in common is edited once, in the part of that file called `shared`, and every document that pulls that content follows identically.